Rosa owns a neighborhood bakery and handles its Facebook Page herself. Each week she has to decide what to post, write it, answer comments and work out what went well, and she wants help with the whole cycle from a single place. The Claude marketplace lists a plugin aimed at this work, called Facebook Posts Skills - Automations.app. It bundles 12 Agent Skills, all for organic Facebook Page posts. Between them, the skills cover editorial briefs, captions, calendars, link previews, accessible visuals, approval packets, post inventory, insights, format reviews, comment drafts, experiments and weekly reports. That range runs from planning a post through to reporting on it afterward. To get the plugin, Rosa opens its marketplace listing and selects "Add to Claude", a link that opens in a new tab.